`user-added`, `user-removed` and `user-updated` are the three participant events in the Zoom Video SDK for Web. `user-added` fires when one or more participants join the session, and `user-removed` fires when one or more leave. `user-updated` fires when a participant's properties change, such as name, mute or video. All three pass the handler an array of `Participant` objects, the records that describe people in the session.

```typescript
client.on('user-added', (payload: Participant[]) => {});
client.on('user-removed', (payload: Participant[]) => {});
client.on('user-updated', (payload: Participant[]) => {});
```